Rafael launched Claude Code in a disposable container with `--dangerously-skip-permissions` and walked away. He came back to find it waiting on a confirmation for a dangerous `rm` command, and he thinks the flag failed.

The flag worked. It starts `bypassPermissions` mode, which disables most prompts and safety checks, not all of them. Claude Code has a list of actions that no mode auto-approves, and in `bypassPermissions` each of them ends in a prompt or a denial by default. The denies for Remove-Item in PowerShell also apply in this mode.

Two exceptions matter for Rafael. In this mode he can turn off the prompt for dangerous `rm` commands, and the sandbox's auto-allow mode can approve some removals in inline scripts. The mode belongs only in isolated containers, VMs, or dev containers without internet access.